A developer may find that Claude Code still offers bundled skills, skills from the managed policy directory, and skills from plugins, yet ignores custom commands in `~/.claude/commands/` and `.claude/commands/`, skills in `~/.claude/skills/` and `.claude/skills/`, and skills or commands in `--add-dir` directories. Plugin folders kept under those two skills directories, known as skills-directory plugins, don't load either. That pattern is what an organization produces by locking the skills surface in managed settings:

```json
{ "strictPluginOnlyCustomization": ["skills"] }
```